Hosting matters when a Microsoft Foundry customer wants thinking blocks to hold in turns kept after compaction. One hosting option supports nine models for the compaction and preserved thinking beta; that is Foundry hosted on Anthropic. The other supports four through the Messages API, namely Claude Haiku 5.5, both Claude Sonnet 5.5 and Claude Sonnet 5.6, and Claude Opus 5.5, with no Fable or Mythos model. The four-model option is Microsoft Foundry (hosted on Azure).